**Q: I just found the Zoom plugin in Anthropic's knowledge-work-plugins repo. Is there a list of Zoom's meeting endpoints somewhere in it, or do I have to piece that together myself?**

There is a list. The partner-built Zoom plugin in the GitHub repository anthropics/knowledge-work-plugins includes a Zoom Meetings API reference at `partner-built/zoom-plugin/skills/rest-api/references/meetings.md`. The file describes itself as the authoritative endpoint inventory for Meetings and says it mirrors the official Zoom API Hub OpenAPI document for that product area. Its HTTP methods and paths are generated from the `paths` object of that OpenAPI document. Endpoints are grouped by tag, such as Archiving, Cloud Recording and Devices, and each row gives the method, endpoint, a short summary and the operation ID.